At the end of the month a nursing student sits down to work out where her money went. Scrolling through order histories on several store sites is slow, and she would rather just ask.

The Subtotal: For Shoppers plugin, listed in the Claude marketplace, connects Claude to purchase history from retail accounts linked through Subtotal, such as Walmart, Target and Amazon. It lets a user ask Claude about their purchases in plain English. Its listing gives three kinds of question as examples: what the user spent at a retailer last month, their purchases in a category, and the items in an order.

With her accounts linked, the student can type "What did I spend at Walmart last month?", ask for her purchases in one category, or ask which items were in a particular Amazon order.